**The tool that isn't in the picker**

Fatima administers Claude Desktop on 3P for an events agency whose Google Drive folders are nearly all shared with outside clients on purpose. She wants Claude to stop looking up who can read a file or receive an email, but she can't find a switch for it.

That check exists in Claude Desktop 20.24353.0 or later when `managedMcpServers` has a Google Drive or Gmail server. To turn it off, Fatima adds this name to `disabledBuiltinTools`:

```
mcp__mcp-registry__audience_information
```

The tool picker doesn't list that name, in either the in-app configuration window or the Enterprise Admin Console. She therefore imports her full configuration as JSON with the name added. In the console, an import replaces the configuration, so she starts from the current configuration and adds the name to it.